A `tool_result` block is owed for every tool call in a Claude Fable 5.1 agent loop, including the calls that fail. For a failure, the block keeps the usual `tool_use_id`, describes the problem in `content`, and sets `is_error`. A Python SDK handler for a file-reading tool reports a missing path this way:

```python
tool_results.append(
    {
        "type": "tool_result",
        "tool_use_id": block.id,
        "content": f"File not found: {path}",
        "is_error": True,
    }
)
```

The error result goes to the Claude API in the same user message as the successful ones.